**`group_by[]` on Get Plugin Usage**

`group_by[]` breaks out the results of `GET /v1/organizations/analytics/plugins` (Claude API, beta) by one or more dimensions: `product`, `rbac_group_id` or `user_id`.

```
GET /v1/organizations/analytics/plugins?group_by[]=user_id
```

Each grouped row includes the requested dimension values as additional fields. Pagination works the same way as for ungrouped responses, through `next_page`. The parameter takes at most 100 entries, and a dimension outside the supported three produces a 400 error.